Freelance copywriter Hana writes for a bike shop and a law office, each in its own Claude Cowork project. She wants the shop's playful voice remembered for shop work and kept apart from everything else, including her everyday chats.

Memory is enabled for Cowork projects, so Claude can remember context from tasks run in a project and apply it to future tasks in that same project. What Claude learns in the bike shop project doesn't carry over to the law office project or any other.

Her everyday chats are a different matter, because a project shares memory with chats outside of projects. To keep the bike shop project's memory fully separate, Hana goes to the project's page and turns off "Use account memory" under Memory.